**Q: I imported `Anthropic.Models.Beta`, thinking it would cover everything beta, and `BetaMessage` still won't resolve. What am I missing?**

You need the namespace one level further down. In the Anthropic C# SDK, `Anthropic.Models.Beta` holds the shared beta constants. The types for the beta messages endpoint, including `BetaMessage` and `BetaRequestMcpServerUrlDefinition`, are in `Anthropic.Models.Beta.Messages`.

```csharp
using Anthropic.Models.Beta;          // shared beta constants
using Anthropic.Models.Beta.Messages; // BetaMessage, BetaRequestMcpServerUrlDefinition
```

A C# `using` directive doesn't import the types of nested namespaces, so the first line alone leaves `BetaMessage` unknown. Add the second line wherever you work with `client.Beta.Messages.*`, and keep the first if the file also refers to shared beta constants.